Unchanged request and response shapes make this port small: the destination still serves the Claude API at `/v1/{endpoint}`, as the first-party Claude API does. The edits are a base URL of the form `aws-external-anthropic.{region}.api.aws`, a replacement authentication method, and `anthropic-workspace-id` sent as a header on inference and resource requests. Check feature support as well, since some platform features differ or are unavailable. Applications built on the Anthropic SDK have a separate client class for the destination, Claude Platform on AWS. That client is in beta, and in Go it is created with `anthropicaws.NewClient()`.